Temperature sets how much randomness enters a language model's predictions during text generation. Lowering it makes the output more conservative and deterministic, so the model keeps to the most probable phrasing and answers. There is a limit to this effect: results will not be fully deterministic even with temperature set to 0, and identical inputs to Claude might still produce different outputs across API calls.